**We use a beta feature that Anthropic's CMEK coverage list doesn't mention. Safe to assume our key covers it anyway?**

Don't assume so. On Claude Platform, beta and research preview features that Anthropic doesn't list in its coverage for customer-managed encryption keys (CMEK) might not be covered by your key. Some pre-release features are listed as covered, such as Claude Managed Agents (beta) sessions and dreams (research preview), but that coverage doesn't automatically extend to unlisted ones.

A related caution applies to Anthropic's list of features that CMEK turns off or changes: it is not exhaustive. Go through that list with your team before you set up CMEK.